Every response needs thinking-block handling once Messages API code moves to Claude Opus 5.6 from Claude Opus 5, 4.8, 4.7, 4.6, 4.5, 4.1, Claude Sonnet 5.5, or Claude Sonnet 5. The tokens those blocks consume belong in your budget as well. An interface that presents thinking to users, or presents the text between tool calls, should request summaries. The setting for that is `display` (`display_` in Ruby, `Display` in C# and Go).